An interactive Model Context Protocol (MCP) client written in async Python has to keep its server connection serviced while it waits for a person to finish typing. Calling `input()` directly inside a coroutine would hold up the event loop, because that function blocks. The 2026-07-28 Python MCP client tutorial solves this by moving the prompt onto a worker thread, passing `input` and the prompt string `"\nQuery: "` as arguments to `asyncio.to_thread`.

```python
while True:
    try:
        query = (await asyncio.to_thread(input, "\nQuery: ")).strip()
    except EOFError:
        break
```